**The Data and privacy page in claude.ai**

The **Data and privacy** page, under **Organization settings** in claude.ai, is where a Claude Enterprise organization sets a finite custom conversation retention period. For Compliance API local sessions, which run on users' machines, the kind of data that the period covers decides whether it counts. A period set for chats applies, and so does one set for all data. Periods set for projects or for artifacts leave local session retention unchanged.